Two purpose-built test sets can reveal different weaknesses in a support ticket router that uses Claude. One collects unusual or complex tickets, at least 80 percent of which should be routed correctly. The other holds standardized inputs that are tested periodically, aiming for 95 percent consistency or better in how similar tickets are classified as time passes. The first set measures edge case handling, and the second measures classification consistency, which is crucial for maintaining routing reliability.